Tomás leads a working group in the Model Context Protocol (MCP) community and serves as sponsor, the person acting on the group's behalf, for a proposal on transport changes. The Core Maintainers have finished voting, and he needs to record what happened.

The Specification Enhancement Proposal (SEP) process gives him two statuses for this moment, and he sets one only after the Core Maintainer decision. If the proposal was approved, he sets `accepted`. That value does not mean the work is finished: an accepted SEP is still awaiting its specification text, its reference implementation and conformance. If the Core Maintainers declined the proposal, he sets `rejected`. In either case he records the outcome on the pull request and in the SEP header.